The Tella connector for Claude, which lets users edit and manage videos from the recording tool Tella in plain language, names its intended audience in its Claude marketplace listing. The listing calls it "Perfect for founders, educators, and teams who record often and want editing to take minutes, not hours." That description of fit and of editing time is the listing's own claim.